Keep-alives, pre-warming and a longer cache duration belong to prompt caching on the Claude API, and they address one specific delay: the first request that arrives after a quiet spell. Each of the three is billed. They bring no gain when traffic is steady, and none when the cached prefix (the opening part of the prompt held in the cache) is short, so either condition is reason to leave them out.